**I'd love to write monitoring rules for Claude in ordinary English and have alerts land in the security tools we already watch. Does that exist?**

Rubrik offers it. Rubrik Agent Cloud integrates with the Claude Compliance API to help organizations control how Claude is used at work. With Rubrik SAGE, teams create natural-language policies that route alerts to their security tools. The integration also lets teams see who is using Claude, review activity when needed, and flag risky behavior.

The Compliance API is available to Claude Enterprise plans and Claude Platform customers. On Claude Enterprise, the Primary Owner must enable it before you connect Rubrik using the Rubrik setup guide.